The author of a weekly coffee-market newsletter tool has Claude pull published prices from the web, then compute month-over-month changes. To avoid paying for sandbox time, the developer planned to do the arithmetic on a separate server.

That workaround isn't needed on the Claude API. When a request includes `web_search_20260209` or later, or `web_fetch_20260209` or later, the code execution tool is free: its calls add nothing beyond the standard input and output token costs. This covers code that Claude runs directly, like the price calculations, and also the code behind dynamic filtering, where Claude filters web results in the sandbox before they reach the context window.

The condition is checked per request and depends on the tool version. A request without one of those web tools falls under standard code execution pricing, which bills by execution time.